**Q: First time working with video here. My Zoom Video SDK callback on Windows hands me a `YUVRawDataI420*`. How do I find out how big the picture is and get at the pixels?**

The frame object has getters for both. `GetStreamWidth()` and `GetStreamHeight()` return its dimensions, and the image data comes as three separate planes, read with `GetYBuffer()`, `GetUBuffer()` and `GetVBuffer()`. The Zoom plugin's Windows Video SDK skill reads them like this inside the raw data delegate's frame callback:

```cpp
void onRawDataFrameReceived(YUVRawDataI420* data) override {
    int width = data->GetStreamWidth();
    int height = data->GetStreamHeight();

    char* yBuffer = data->GetYBuffer();
    char* uBuffer = data->GetUBuffer();
    char* vBuffer = data->GetVBuffer();
}
```

In the skill's example, the three buffers plus the width and height are then passed on to a function that converts YUV420 to RGB before the frame is drawn.